**Claude Code v2.1.296 and v2.1.299: handling of non-UTF-8 files**

Versions v2.1.296 and v2.1.299 mark changes in how Claude Code treats files whose bytes don't decode as UTF-8. Before v2.1.296, Edit and NotebookEdit went ahead with an edit to such a file and saved each undecodable byte as `U+FFFD`, the replacement character. Before v2.1.299, Write could replace such a file and save it as UTF-8. Anyone running those earlier versions should update Claude Code.